**`SessionStart` hook event in Claude Code**

`SessionStart` is a per-session hook event in Claude Code. It runs when Claude Code begins a new session and also when it resumes an existing one. Hooks are user-defined handlers that execute automatically at such lifecycle points, and this event suits preparation work: loading development context like existing issues or recent changes to the codebase, or setting up environment variables.